"I want video calls in my real estate app," writes a solo developer, Sofia, and adds nothing more. The sentence could mean ordinary Zoom meetings placed in her app or a video screen of her own design.

For cases like this, the partner-built Zoom plugin in Anthropic's knowledge-work-plugins repository has an ambiguity rule. Its Query Routing Playbook, a reference file of the `zoom-general` skill, tells Claude that if confidence is low, it should ask one focused question before final routing. Two examples are given:

- "Do you need embedded Zoom meetings, or a fully custom video session UI?"
- "Is webhook latency acceptable, or do you require persistent low-latency events?"

The first fits Sofia, since embedding routes to `zoom-meeting-sdk` and a custom session to `zoom-video-sdk`. The second separates `zoom-webhooks` from `zoom-websockets`.